**Q: A colleague told me Carta Healthcare cut its data abstraction time by about two-thirds using Claude. Is that figure accurate?**

It matches what Anthropic reports. According to *The Founder's Playbook: Building an AI-Native Startup*, Carta Healthcare uses Claude to power its clinical abstraction platform, and the platform reduces data abstraction time by 66%, which is roughly two-thirds. Abstraction here refers to extracting data from clinical records. The playbook gives a volume figure alongside the time saving: the platform processes 22,000 surgical cases per year. Both numbers come from Anthropic's summary of Carta Healthcare in the guide's list of founder stories.